**Wrapping a session event send in my own span (Anthropic C# SDK)**

*Need code. I send a user message to a session with `client.Beta.Sessions.Events.Send` and want my own OpenTelemetry span around it.*

Create an `ActivitySource` from `System.Diagnostics`, start an activity (your span), and send the event inside its `using` block:

```csharp
var source = new ActivitySource("MyService");

using (source.StartActivity("summarize_issues"))
{
    // parameters holds a user.message event.
    await client.Beta.Sessions.Events.Send(session.ID, parameters);
}
```

`"MyService"` names the source, and `"summarize_issues"` names the span. The method sits under the SDK's `Beta` namespace and takes `session.ID` plus `parameters`, which holds the `user.message` event. Because the call runs inside your span, that span contains the SDK span, which contains the Claude API span. Add `"MyService"` to your tracer provider with `AddSource`, next to `com.anthropic.sdk.csharp*`.